When an agent in the claude-quickstarts `openshell/` demo can read, write and grep but each bash call fails with `open /dev/ptmx: permission denied`, the sandbox policy is missing its pseudo-terminal paths. The worker starts bash on a pseudo-terminal, so it needs access to those devices. An existing sandbox will not pick up the correction, since OpenShell file rules cannot change after a sandbox starts, and a fresh session is required to verify it. The two entries to put back under `read_write` in `policy.yaml` are `/dev/ptmx` and `/dev/pts`.